`design-mcp-workflow`, a skill in the partner-built Zoom plugin for Claude in the anthropics/knowledge-work-plugins repository, lists five topics under its "Covers" heading. They are MCP fit assessment, REST API vs MCP boundaries, hybrid architectures, connector expectations, and Whiteboard-specific MCP routing. In this skill, MCP refers to having Claude or another MCP-capable client interact with Zoom via tool calls, as opposed to using only deterministic API code.